Someone who already uses the Claude sidebar in Google Docs and now wants it in Sheets and Slides has nothing more to install. All three apps are covered by one listing in the Google Workspace Marketplace, installed once with a Google account permitted to add Marketplace apps. The extension is Claude for Google Workspace, a beta offered on Pro, Max, Ultra, Team, and Enterprise plans.